A Linux application built on the Zoom Video SDK may need to control its own audio, video or screen share, to receive what other participants send, or to feed custom data into a session. The partner-built Zoom plugin in anthropics/knowledge-work-plugins assigns each need its own mechanism in the architecture guide of its video-sdk skill. Helpers handle your own streams (Pattern A), Pipes deliver others' data (Pattern B), and Virtual Devices inject custom data (Pattern C). Together these three make up "Subscribe & Use", the third and last step of the guide's three-step pattern.